Closing out a member's request for a higher cap in Claude Enterprise ends in one of two outcomes. Granting it means supplying the new cap yourself, since the request carries no requested amount, and refusing it needs the request ID but no `amount`. If your own tooling informs the requester, add `suppress_notification: true`. The Python SDK methods for the Spend Limits API are `approve` and `deny`, and you call one of them:

```python
client.beta.organization.spend_limits.increase_requests.approve(
    "slir_01AbCdEfGhIjKlMnOpQrSt", amount="75000", suppress_notification=True
)

client.beta.organization.spend_limits.increase_requests.deny(
    "slir_01AbCdEfGhIjKlMnOpQrSt", suppress_notification=True
)
```